**Q: I'm fine with just the Community label for my MCP connector. So I can skip the stricter rules, since those are for Verified, right?**

No. Every MCP server in the Claude connector directory must meet the criteria in the connector pre-submission checklist, whether it carries the Community label or the Verified label. A Community connector still needs separate read and write tools, tool names of 64 characters or fewer, and a `title` on every tool plus the applicable hint: `readOnlyHint: true` for read-only tools and `destructiveHint: true` for tools that modify or delete data. It also can't have prompt-injection patterns in tool descriptions. What differs between the labels is the review process, since Verified review adds a functional test of each tool by reviewers.